Sampling parameters and assistant prefill are two request patterns that Messages API code gives up on the way to Claude Haiku 5.5. The sampling parameters to delete are `temperature`, `top_p` and `top_k`. Prefill means closing `messages` with an assistant turn that the model is meant to continue; the array should finish on a user turn instead:

```json
"messages": [{ "role": "user", "content": "..." }]
```

Both changes apply whichever earlier Haiku model the code started from.